No beta header or client setting turns on larger native images in the Claude API; the choice of model decides it. Claude Haiku 4.5 works within a 1,568 px long edge and 1,568 visual tokens (28×28-pixel patches), the bounds for every model outside the Claude 4.7 and later group. Claude Opus 5.6, like the rest of that group, automatically allows a 2,576 px long edge and 4,784 visual tokens. The smaller pair of bounds is the standard tier, and the larger pair is the high-resolution tier.